**Claude usage bundle sizes and prices?**

*What do they cost, and how much do I save on each?*

Claude sells three sizes of usage bundle, each a prepaid amount of usage credits for Pro, Max, Ultra, and Team plans:

| Bundle | Discount | You pay |
| --- | --- | --- |
| $50 | 10% | $45 |
| $250 | 20% | $200 |
| $1000 | 30% | $700 |

The first column is the bundle's value in usage credits, and the last is what you are charged. For example, $200 buys $250 worth of credits, and the top 30% discount comes only with the $1000 bundle. Anthropic can change prices and plans at its discretion.